The **Compliance API** toggle is on the Claude Console's Compliance page, platform.claude.com/data-controls/compliance. For a workspace on Enterprise Frontier Safeguards (EFS), in beta on Claude Models on Google Cloud (Anthropic managed), check that the toggle is on before sending requests, and keep it on. A request sent while the Compliance API is off might have no Transcript, even after you turn it on. Open the page in another tab while you configure the workspace on the Data retention page.